**I thought the lite hill-climbing report was the same as the full one with less styling. Will it still preview the plots my Claude app generates?**

No, artifact handling is a real difference between them. For evals run through `/claude-api hillclimb`, the full viewer renders artifacts such as plots, images and PDFs in its Transcripts tab. It has prebuilt slots for them, and your runner only fills those slots by writing `attachments` lists on `results.jsonl` rows and trace turns. The lite report renders none of it. It links each trace file, the saved conversation for a case, and you open the files named in each `ref` yourself.